**Q: prefix_diff.py gave one `pattern`, and the Claude API's response header gave another for the same requests. Which goes in my report?**

Go with the API's header. `prefix_diff.py` compares captured requests to spot edits that invalidate replayed thinking blocks on preserved-thinking models such as Claude Fable 5.1. Its verdict borrows the API's vocabulary, as in `pattern=system_rerendered`, which can make it look official, but that `pattern` value is the script's guess at what kind of edit happened. Whenever the script and the API's own response header disagree, the header is the authority, and its value is the one to record.